Turning on Skills alone is not enough to let members of a Claude Enterprise organization use a skill. Because skills depend on code execution, a second toggle in Organization settings has to be on as well. It is labeled "Cloud code execution and file creation", or "Code execution and file creation" in consoles that still show the other name. With either toggle off, no skill is usable.